**Annotated bibliography: three Claude Platform references**

The entries below cover material for working with the Claude API. Each gives the address, the kind of content and a note on when to cite or consult it.

**Anthropic. *Claude Cookbook.*** https://platform.claude.com/cookbook
A set of code samples and implementations that a developer can replicate. Consult it when the question is what working code for Claude looks like and the aim is to reproduce it in a project.

**Anthropic. *Use case guides.*** https://platform.claude.com/docs/en/about-claude/use-case-guides/overview
In-depth production guides for building common use cases with Claude. The address above is the overview page. These guides should not be cited as part of the Cookbook, because the two differ in kind: the Cookbook supplies replicable code, and a use case guide treats a common use case thoroughly with production in view.

**Anthropic. *API primer for Claude ingestion.*** https://platform.claude.com/docs/en/claude_api_primer
A concise guide to the API. Its audience sets it apart from the two entries above, since it is meant for ingestion by Claude, that is, for Claude to read as input. Note the underscores in the final path segment, `claude_api_primer`, when copying the address.

**How the three relate.** A developer who wants sample code opens the Cookbook, and one who is preparing a common use case for production reads the matching guide. When the reader is Claude and a brief account of the API is needed, the primer is the entry to supply.